Building an internal admin screen for a museum, a developer needs a dropdown that controls whether staff get the exhibit-label plugin forced on them, preinstalled, offered, or kept out of sight.

Those four choices match installation settings in the Claude Enterprise Plugins API, which determine who can use an organization-owned plugin:

| Value | What members see |
| --- | --- |
| `required` | Installed, cannot be removed |
| `auto_install` | Installed, can be removed |
| `available` | Can be installed on request |
| `not_available` | Hidden |

The value travels in fields named `installation_preference`. On the plugin object it appears as `organization_installation_preference`, and on the marketplace object (the container of plugins) as `default_installation_preference`. With an Enterprise Admin API key, the screen reads settings from `GET /v1/organizations/plugins/{plugin_id}/installation_settings` and saves one with `POST /v1/organizations/plugins/{plugin_id}/installation_settings/{target}`.